# How to look up a TRES Finance balance at a past date

These steps follow the report catalog of the tres-report-advisor skill in the TRES Finance plugin for Claude Code. A commit is a snapshot of the data that TRES Finance actually collected; Time Capsule is an export option that reconstructs balances instead.

1. **Start from Asset Balances** (`RAW_BALANCES`). An ordinary export shows current balances, for which the catalog calls this report the source of truth. It matches the Assets UI and has six tabs: By Asset, By Wallet, By Platform, By Position, Cost Basis and raw_data.
2. **Enable Time Capsule and select the date.** Exporting this way generates Historical Balance Format (`HISTORICAL_BALANCE`), which is not a standalone UI report.
3. **Read the familiar columns.** They are those of Asset Balances, among them Amount (T), Fiat Value ($), Unit Price ($), Cost Basis ($), Unrealized Gain ($), Balance State, Reconciliation Status and Is Verified, now showing balances reconstructed at the selected date.

No commit has to exist at that date, which separates this route from the commit-based Archives report. The catalog makes Historical Balance Format its default recommendation for most "historical balance" questions and lists three uses: closing a month without a prior commit, confirming a balance for an auditor and ad-hoc historical lookups.

Historical lookup is one of several jobs for Asset Balances, and the one that needs Time Capsule. The others are portfolio overview, wallet audits, cost basis review, cleaning up unverified tokens and checking staking positions by filtering Balance State.